**What's the point of user profiles on Claude Platform?**

*Multi-tenant app, one Anthropic organization, hundreds of customers. Why bother creating a profile for each?*

Attribution. With user profiles, Anthropic can distinguish one end customer's traffic from the traffic of your other end customers and from your own. That separation means a restriction or a ban can be applied to a single user profile.

For this to work, each request you make on an end customer's behalf has to carry the ID of that customer's user profile, so send it on every such request. The profile is also what a Verification Portal enrollment link is created for, when a customer wants an Anthropic program they're approved for to apply through your platform.